**Q: My sales team lives in Zoho CRM, and someone mentioned that Claude can connect to it. Is there something for that, and what is it supposed to do?**

Yes. The Claude marketplace has a listing named Zoho CRM, at claude.com/marketplace/plugins/zoho-crm, and it carries the description "MCP Server for Zoho CRM Workflows". MCP stands for Model Context Protocol, and an MCP server supplies tools that Claude can call. The page has an "Add to Claude" link for adding it. According to the listing, the purpose is to automate work on three kinds of Zoho CRM data, namely leads, deals and contacts. Its own wording is: "Enable MCP to automate Zoho CRM leads, deals, and contacts using actions."